**`Your prompt was not sent to it`**

`Your prompt was not sent to it` is part of a message that Claude Code prints, along with the reason, when you resume a running background session from the shell and the prompt on the command line is held back. There are two causes: the prompt starts with `/` or `!`, or the session is waiting on your answer to a question. In both cases Claude Code doesn't open the session. This command triggers it:

```bash
claude --resume <session> "/clear"
```